A mobile game studio already calls Claude from its backend through a Google Cloud project. Its programmers now want Claude's help with their coding, and the manager would like that to go through the same project.

Claude Code can be used with a Google Cloud project by way of Claude Models on Google Cloud (Anthropic managed). That offering is the Claude API run by Anthropic, with Google Cloud handling access and billing, and Claude Code is one of its supported areas alongside Messages API features, Claude Managed Agents, and administration and compliance.

Setup steps and feature availability for this combination are on the page titled Claude Code with Claude Models on Google Cloud (Anthropic managed), at https://code.claude.com/docs/en/claude-models-on-google-cloud-anthropic-managed. The studio follows those steps and checks there which Claude Code features are available before rolling it out.